**Incident review: `thread_fingerprint_mismatch` after a configuration rollout**

*Setting.* A deployment agent uses message threads, the Claude API beta feature that stores a conversation briefly on the server so that later (continue) requests send only new messages. The agent connects to an MCP server and reads its request settings from a shared configuration.

*What happened.* A rollout changed three settings while threads were open: it raised `max_tokens`, added another beta to the `anthropic-beta` header, and rotated the MCP authorization token. Continue requests began failing with a 400 error, code `thread_fingerprint_mismatch`. The error message names the fields that differ, which narrowed the search.

*Cause.* The set of betas is a fixed field. So are `model`, `tool_choice`, `thinking`, `mcp_servers` (except each server's authorization token), `context_management`, `output_config`, the `skills` in `container`, and the top-level `cache_control`. All of them must appear on every request of a thread with the create request's values.

*What was harmless.* `max_tokens` is a free field, like `stop_sequences`, `stream`, `metadata` and `service_tier`, and may vary from turn to turn. The token rotation was allowed as well, since an MCP authorization token can change between requests.

*Actions.*

- Capture the fixed values when a thread is created and reuse them until that thread ends.
- Keep sending `mcp_servers` on every request that uses MCP, and `container` on every request that uses a container. The API stores neither MCP server URLs, MCP authorization tokens, nor the container `id`.
- Decide on server-side fallback once per thread. The `fallbacks` field goes on all of a thread's requests or on none, so a planned switch that enables it applies only to newly created threads.